# Decision guide: `/v1/tunnels` or `/v1/organizations/tunnels`?

The Claude API currently exposes MCP tunnels under two paths. The older one, `/v1/organizations/tunnels`, belongs to the Admin API. The newer one belongs to the Tunnels API, which supersedes the Admin API's tunnel endpoints and includes Get Tunnel, `GET /v1/tunnels/{tunnel_id}`, for fetching a single tunnel by its ID.

**You are writing new code that looks up a tunnel.** Choose Get Tunnel in the Tunnels API, since it is the successor. Send `anthropic-beta: mcp-tunnels-2026-06-22` with the request; the Tunnels API requires that beta header.

**You have working code on `/v1/organizations/tunnels`.** Those Admin API endpoints remain available, but their availability is tied to a migration window. The code can keep running during that window, and the move to the Tunnels API is work to plan for. When a call moves, it needs the `mcp-tunnels-2026-06-22` beta header along with the new path.

**You want an interface that will announce changes ahead of time.** The Tunnels API does not promise that. It is in research preview and may change without a deprecation period. Staying on the Admin API paths does not remove the issue, because they are superseded and last for the migration window.

In practice the choice is between two kinds of change:

- Admin API tunnel endpoints: already superseded, available during the migration window.
- Tunnels API: the replacement, in research preview, subject to change with no deprecation period.

Keeping tunnel calls in one small module limits the edits in either case.